Adding the cluster, or adding each host, is how you restore an install that was removed from a Claude Enterprise MCP tunnel to make room for a new certificate authority (CA). Don't reuse a revoked CA when you do so. If the hosts have no first host left, get new tokens first and set up a Docker Compose host with the same tunnel and routes. In that setup, skip **Create a tunnel and its tokens**.